Web code loaded in Zoom's embedded browser reaches the Zoom client's APIs, which cover meeting, user and UI functions, through an SDK bridge. In a Zoom App's frontend, that means writing `import zoomSdk from '@zoom/appssdk'` and calling methods such as `zoomSdk.config({...})` and `zoomSdk.getMeetingContext()`. According to the Zoom Apps architecture reference in the partner-built Zoom plugin, part of Anthropic's knowledge-work-plugins GitHub repository, the package that fills this bridging role between frontend and client is `@zoom/appssdk`.